# Customer and Agent Compared in Zoom Co-Browsing

The Zoom plugin's customer support co-browsing guide, in the repository anthropics/knowledge-work-plugins, begins from one difficulty: customers have trouble describing issues or completing complex forms, so calls run long and frustration is high. Its answer is the Zoom Cobrowse SDK, through which agents view and assist a customer's browser in real time, with privacy controls covering sensitive data. The two participants are treated differently in the guide's example.

| | Customer | Support agent |
|---|---|---|
| `role_type` in the token | 1 | 2 |
| Annotation setting | `allowCustomerAnnotation: false` | `allowAgentAnnotation: true` |
| Can annotate | No | Yes, to highlight fields |
| PIN | Sees it and shares it | Is given it by the customer |

**What the roles share.** Both are identified by a JWT (JSON Web Token) with the same payload fields: `app_key`, filled from `process.env.ZOOM_SDK_KEY`, then `role_type`, `user_id`, `user_name`, `iat` and `exp`. The number in `role_type` states which role the token represents.

**Where annotation is decided.** Both annotation flags sit in the settings of the customer page:

```javascript
allowAgentAnnotation: true,    // Agent can highlight fields
allowCustomerAnnotation: false, // Customer can't annotate
```

**What the customer is told.** The customer page listens for two events on the SDK's session object. The event `pincode_updated` delivers `payload.pincode`, and the page displays it under the text "Share this PIN with your support agent:". The event `agent_joined` prompts the notification "Agent is now viewing your screen".